The offset self-check in the `onboarding` skill of the Claude for Manufacturing plugin cross-checks a shared event to detect clock skew. If it finds a skew and the user insists the config is right, the skill tells Claude to report the skew and not override, because a real clock drift is a finding worth surfacing to the plant's IT. If no shared event exists to test the offset against, Claude records the config as declared but unverified and puts it on the gaps list.